**Which permission lets a worker pick up jobs**

A robotics lab runs its own process that fetches an agent's pending jobs, confirms receipt and reports that it is still alive. The developer assumed this counts as editing the environment and listed `environments.update` as the requirement.

That process is a self-hosted sandbox worker, and on Claude Models on Google Cloud (Anthropic managed) its queue actions need the IAM permission `environments.processWork`, which is separate from `environments.update`. It authorizes polling for work, plus updating, acknowledging, sending heartbeats for and stopping work items:

```
GET  /v1/environments/{environment_id}/work/poll
POST /v1/environments/{environment_id}/work/{work_id}
POST /v1/environments/{environment_id}/work/{work_id}/ack
POST /v1/environments/{environment_id}/work/{work_id}/heartbeat
POST /v1/environments/{environment_id}/work/{work_id}/stop
```

By contrast, `environments.update` covers only `POST /v1/environments/{environment_id}`. Granting `roles/claude.user` or `roles/claude.admin` on the Google Cloud project supplies `environments.processWork`, along with the other permissions that a worker needs.